What is the right order for taking an agent offline, repairing it and bringing it back? Rashid, who looks after a trivia app's question-writing agent, wants the sequence settled before he touches anything.

For an agent that risk detection flagged in Claude Managed Agents, the sequence has three steps:

1. Go to the page with the agent's findings, click **Pause agent**, and confirm.
2. Apply the fix, and update existing sessions, which keep the tools that they started with.
3. Click **Resume**, then confirm with **Resume agent**.

The first step has a lasting effect. Besides stopping running sessions and blocking new ones, the pause ends the sandboxes of all the agent's sessions, and the third step doesn't restore them. Rashid also checks whether automatic pause is on, since the next check can then pause the agent again.